"One of my mail rules keeps catching the wrong messages. Can you look at it and remove it?" That request reached Hana, the developer who looks after a small law office's integrations. She needs to inspect exactly one rule and then get rid of it, leaving the others alone.

The Zoom Mail API addresses a single email filter by adding its identifier, `{filterId}`, to the filters path:

```
GET    /emails/mailboxes/{email}/settings/filters/{filterId}   # get_email_filter
DELETE /emails/mailboxes/{email}/settings/filters/{filterId}   # delete_email_filter
```

Hana first sends `GET`, the `get_email_filter` operation, which retrieves the specified filter so she can confirm it is the right one. She then sends `DELETE` to the identical path, the `delete_email_filter` operation, which deletes it. Both requests go to the base URL `https://api.zoom.us/v2`, as listed in the Mail reference of the Zoom plugin in anthropics/knowledge-work-plugins.